**Decision guide: attaching artifacts to a hillclimb report**

Hillclimb reports (state schema v2) can show files next to transcripts. An `Attachment` object has a `ref` that locates the artifact, an optional `alt` string, and an optional `kind`. When `kind` is left out, it is inferred from `ref`. Three choices determine what a reader of `report.html` sees.

**Which kind gives the display you want?**

| `kind` | Display |
|---|---|
| `image`, `svg` | Inline |
| `html` | Sandboxed, scrollable iframe |
| `pdf` | Browser's native viewer, in a scrollable embed |
| `json`, `text`, `code` | A `<pre>` block |
| `file` (docx, pptx, anything else), `url` | Download/open chip |

Those nine values are the complete set, and all of them come with a Hide/Show toggle.

**How should `ref` point to the content?** It accepts a path relative to the flow root, a `data:` URI, or a URL. File size matters for paths. A file below 2 MB is inlined as `data:` when the report is built, and a larger one turns into a download chip. To have a diagram visible in the page, keep it under that limit.

**Is the artifact an input or a per-rep output?** An input that belongs to the eval case goes in the `attachments` array of the `Example`, and it renders above the first user turn of the transcript. A screenshot of what one repetition produced goes on that repetition's `RepResult` in the singular `attachment` field. That field is a plain string with a relative path, not an `Attachment` object.